**The `mime_type` parameter of `@mcp.resource()`**

`mime_type` is a parameter of the `@mcp.resource()` decorator in the Model Context Protocol (MCP) Python SDK. It gives clients a hint about the kind of data a resource returns, which can be of any type, including strings, JSON and binary. Use `application/json` for structured JSON data, `text/plain` for plain text content, or any other valid MIME type for other formats. This resource lists the IDs in `docs` and declares JSON:

```python
@mcp.resource(
    "docs://documents",
    mime_type="application/json"
)
def list_docs() -> list[str]:
    return list(docs.keys())
```